A support team lead wants her chat bot to hear from Linear only about issues and comments, and she wonders which other kinds of records she could subscribe to later. The choice is made in the `resourceTypes` input of Linear's `webhookCreate` mutation, which registers a webhook, a URL that Linear sends `POST` deliveries to. The `linear-api` skill reference in Anthropic's claude-tag-plugins repository lists ten accepted values: `Issue`, `Comment`, `Project`, `Cycle`, `IssueLabel`, `Reaction`, `ProjectUpdate`, `Document`, `Attachment` and `User`. For her bot, `Issue` and `Comment` are enough. If she later wants project status posts, the value is `ProjectUpdate`, and for labels it is `IssueLabel`. An existing webhook is changed with `webhookUpdate(id, input)`.